"Who here uses Claude, and what are they pasting into it?" A data security analyst at a retailer gets this question from her manager. She can answer it for SaaS apps and laptops, but for the company's Claude Enterprise chats she has only a survey.

MIND, from Mind Security Inc, integrates with the Claude Compliance API to answer both halves. It discovers Claude usage across the organization, correlates it with user identities, and classifies the data shared in chats and files. Her team can then detect data risk in Claude alongside SaaS, endpoint, and GenAI activity.

Chats and uploaded files are available through the Compliance API for Claude Enterprise; conversation content is not available for Claude Platform. To begin, she asks the Primary Owner, the only role allowed to do so, to enable the API from Organization settings > API. An access key is then created under Keys.